Account details, key contacts and earlier escalations come from the CRM when one is connected, and related bug reports, feature requests and engineering status come from a connected project tracker. Alongside these, Claude collects related tickets, communication history and past troubleshooting from the support platform, internal discussions and similar customer reports from chat, and known issues, workarounds and documentation from the knowledge base. Anthropic's customer-support plugin sets out this context-gathering as step two of its customer-escalation skill.